Two engineers at a fleet-maintenance software company disagree about when an old storage bucket can go: one guesses a week, the other the end of the quarter. Their Java service calls Claude on Google Cloud's Agent Platform, and the bucket was recently replaced in their setup for Enterprise Frontier Safeguards (EFS, in beta), which stores encrypted copies of covered prompts and responses.

Neither guess is needed. Retrieving the project's data controls through the beta data controls API on the Claude API gives the actual time. Once EFS stops using a key or bucket for new data, it is listed under `retired_keys` or `retired_buckets`, and it must be kept until the `expires_at` time shown there. Their Java code reads that field as `expiresAt`, the same name PHP uses; C# and Go spell it `ExpiresAt`. Until then, the bucket keeps working with the access they granted.